The `code_execution` tool lets Claude run Bash commands and work with files in a sandbox during a Claude Messages API request. To enable it, add an entry to the `tools` array with a versioned `type` and the name `code_execution`. This Python SDK call turns it on for `claude-opus-5-6`:

```python
client = anthropic.Anthropic()

response = client.messages.create(
    model="claude-opus-5-6",
    max_tokens=4096,
    messages=[
        {
            "role": "user",
            "content": "Use the code execution tool to calculate the mean and standard deviation of [1, 2, 3, 4, 5, 6, 7, 8, 9, 10]",
        }
    ],
    tools=[{"type": "code_execution_20250825", "name": "code_execution"}],
)
```